**Q: How long can my MCP server's tool descriptions be in Claude Code, and can I change that?**

Claude Code has two default limits on what it sends to the model. MCP tool descriptions and MCP server instructions are limited to 4096 characters, while the description of a tool that Claude loads through tool search is limited to 16384 characters.

`CLAUDE_CODE_MAX_MCP_DESCRIPTION_LENGTH` changes this in v2.1.280 or later. The one number you give replaces both defaults, so a value such as `8000` raises the 4096 limit and lowers the 16384 limit at once.

```json
{
  "env": {
    "CLAUDE_CODE_MAX_MCP_DESCRIPTION_LENGTH": "20000"
  }
}
```

Only a positive whole number in plain digits counts. With anything else, the variable is ignored and the defaults stay in force.